The `id` of a `server_tool_use` block identifies one web search call in a Claude Messages API stream. That block type, distinct from the `tool_use` type seen with custom tools, arrives with `"name":"web_search"`. In Anthropic's example with Claude Opus 5.6, the call opened like this:

```sse
event: content_block_start
data: {"type":"content_block_start","index":1,"content_block":{"type":"server_tool_use","id":"srvtoolu_014hJH82Qum7Td6UV8gDXThB","name":"web_search","input":{}}}
```

The `web_search_tool_result` block that came next repeated `srvtoolu_014hJH82Qum7Td6UV8gDXThB` in its `tool_use_id` field.